An engineering manager at a small online shop, Helen keeps a spreadsheet of the outside code that her team builds on, with one column for the terms under which each piece is published. A developer has proposed starting from Anthropic's Customer Support Agent sample, so she needs to fill in a new row.

That sample belongs to Claude Quickstarts, the GitHub repository `anthropics/claude-quickstarts`, which collects projects that developers can build upon and customize when working with the Claude API. The repository is licensed under the MIT License. Its README states: "This project is licensed under the MIT License", and it refers readers to the repository's `LICENSE` file for details.

Helen writes "MIT License" in the column for Claude Quickstarts. To read the details, she opens the file named `LICENSE` in `anthropics/claude-quickstarts`, which the README links to.